**Managing an MCP server without attaching to a Claude Code background session**

You can reconnect an MCP server, turn it on, or turn it off in a Claude Code background session while no terminal is attached. The `/mcp` settings list is refused in that state because it needs an interactive dialog, and attaching from agent view is one way around the refusal. The other way is the peek panel: from there, send `/mcp reconnect <server>`, `/mcp enable <server>`, or `/mcp disable <server>`.